**`errored` results in the Message Batches API**

An `errored` result in a Claude Message Batch means that the request ran into an error and no message was created. Possible causes include an invalid request and an internal server error. The details are in the result's `result.error` field, which is set to the standard API error shape. Requests that end with this result type are not billed.